Microsoft 365 Copilot customers can work side by side with Copilot to build workbooks, edit them, and analyze them in Excel. Anthropic states, in its discussion of deployment flexibility for Claude in Excel and PowerPoint, that Claude natively powers the Excel feature behind this. The feature's name is Agent Mode.